**A retention change that reaches further than planned**

Selecting **Standard data retention** (30-day retention) for a workspace in the Claude Console may sweep in traffic the administrator wasn't thinking about. Some apps let people sign in with a Claude Console account without choosing a workspace, and those requests have to land somewhere. If that landing place has 30-day retention on, they are retained too, so an organization that doesn't want them kept should enable the setting on another workspace. The place they fall back to is the default workspace.